**Q: How do I get my own page out of the way once a Zoom meeting begins in the browser?**

For the Zoom Meeting SDK's Client View on the web, the troubleshooting guide in the partner-built Zoom plugin, in Anthropic's `knowledge-work-plugins` repository, gives two CSS rules for hiding your app when the meeting starts:

```css
body.meeting-active .your-app { display: none !important; }
body.meeting-active { background: #000 !important; }
```

Both rules apply when the `body` element has the `meeting-active` class. The first hides elements with the `your-app` class inside the body, and the second sets the body's background to black. Each declaration is marked `!important`. The guide lists these rules among its Client View CSS fixes.